**Experienced Claude Code user here. I gave `/plugin install` a git address (`owner/repo`) directly and got `Marketplace "<name>" not found`. I remember this never working. Is that form unsupported?**

Your memory matches older releases. Before v2.1.337, Claude Code showed that message for `/plugin install <git address>` even when you typed the command yourself.

On v2.1.337 or later, two things matter when this message appears. First, type the command in the session while Claude is idle. Second, if the address is an `https://` one, leave out any username. For a GitHub repository, the command has this form:

```text
/plugin install owner/repo
```